**Support bot. Answers from our FAQ, but will also bang out a script or an essay if asked. Classification?**

Promptable. On Claude Platform, a support assistant falls in the promptable class if end customers can also have it write code or an essay, and yours does both. The classification rests on what end customers can do with the product, so being mainly an FAQ bot doesn't decide it.

To be non-promptable, a support assistant answers only from your help content and declines everything else. In your case, that means the requests for scripts and essays get declined while questions covered by your help content get answered.